"Something went wrong" is all that recruiters see when a job posting analyzer fails to open a vacancy page. The developer wants the message to say whether the trouble lies with the page, the request volume, the app's own cap or the service.

The web fetch tool on the Claude API separates these cases through `error_code`, found inside a `web_fetch_tool_result_error` in the body of a 200 response:

* `url_not_accessible`: the fetch failed with an HTTP error.
* `too_many_requests`: the rate limit was exceeded.
* `max_uses_exceeded`: the maximum number of web fetch uses was exceeded.
* `unavailable`: an internal error occurred.

The cap on uses is the `max_uses` field of the Messages API tool definition:

```json
{ "type": "web_fetch_20250910", "name": "web_fetch", "max_uses": 5 }
```

On Claude Managed Agents, web fetch comes without `max_uses`. Mapping each of the four codes to its own sentence gives recruiters a specific explanation.